Fans using a football club's trivia bot should get answers drawn from the league's official sites. The developer tried adding a line to the prompt asking the agent to stick to those sites, and now wants a setting instead of a request.

On Claude Managed Agents, web search and web fetch can be restricted with `allowed_domains` and `blocked_domains`. For the trivia bot, `allowed_domains` is the one that names the league sites to permit; `blocked_domains` names sites to exclude. These fields have rules, and there are validation errors to handle.

Two other controls also apply in a session: `allowed_hosts` and the organization's web settings in the Console. If a permitted league site stays unreachable, the developer should check those as well. The Web Search & Fetch Restrictions documentation under `https://platform.claude.com/docs/en/managed-agents/` on platform.claude.com explains the rules, the errors and mid-session changes.